**`credential_id` and `previous_credential_id`**

`credential_id` holds a Claude Tag Bundle credential's `id` on the Activity Feed events `ccr_agent_proxy_credential_created`, `ccr_agent_proxy_credential_updated`, and `ccr_agent_proxy_credential_deleted`. The event `ccr_agent_proxy_credential_rotated`, recorded when a secret is replaced outside the Claude Tag API (beta, Claude Enterprise only), has two ID fields. There `credential_id` is the `id` after the change, and `previous_credential_id` is the `id` before it.